`updatePromptOutput()` builds the code review prompt in the playground skill's diff review template (anthropics/claude-plugins-official). With no comments, it shows "Click on any line to add a comment...". Otherwise the text starts with "Code Review Comments:" and adds three lines for each commented diff line:

```javascript
output += `📍 ${file}:${lineNum}\n`;
output += `   Code: ${content.trim()}\n`;
output += `   Comment: ${comments[lineId]}\n\n`;
```

The first gives the file and line number, the second the trimmed line content, and the third the reviewer's comment.